Does running custom tools on your own machine for Claude Managed Agents open an inbound door? It does not, since both directions use your Anthropic API key on connections that your process makes. Tool requests (`agent.custom_tool_use`) come down the event stream you opened, and replies (`user.custom_tool_result`) go up with `events.send()`. There is no public endpoint and no unauthenticated listener, because the process doing this work, the orchestrator, acts as a client and not as a server.